**Spotting an old event that the feed now serves differently**

Detecting a removal or rewrite on the Activity Feed long after the fact takes a baseline: the Access Transparency events you exported at the time. Compare a fresh export of the same range against them. The retained copies have a second use, because you can prove whenever you like that the beta transparency log still commits to them under its current checkpoint. That proof comes from `axt-verify events FILE`, which never reads the feed itself.